**For an experiment I want three alternative continuations from turn 8 of one Claude Sonnet 5.5 conversation. Do the copies keep the reasoning from turns 1 to 8?**

They do, on one condition: each branch must replay the history unchanged up to the fork point. Claude Sonnet 5.5 uses preserved thinking, so the Claude API checks every `thinking` block against the `system` prompt, the `tools` and the messages that preceded it. Three branches that resend turns 1 to 8 exactly as before and differ only from turn 9 onward all pass.

A variant that isn't a faithful replay doesn't qualify. Reasoning cannot be carried into a new conversation, so pasting the old thinking blocks under a different history fails. Start any such conversation from a summary.